**Controller and processor compared in the privacy-legal cold-start interview**

The setup interview of the privacy-legal plugin (Anthropic's claude-for-legal repository) asks whether a company is mostly a controller, mostly a processor, or both. A controller, in the interview's terms, handles its own users' data for its own purposes. A processor handles customers' data for the customers' purposes. The answer feeds `/dpa-review`, the skill that reviews data processing agreements (DPAs). That skill auto-detects which side of a DPA the user is on and applies the matching half of the team's playbook.

| | Processor | Controller |
|---|---|---|
| Whose data | Customers' data | The company's own users |
| Whose purposes | The customers' | The company's own |
| Direction of the DPA | Customers send one to the company | The company sends one to vendors |
| What the interview asks | What the company offers or accepts | What the company requires from vendors |

On the processor side, the interview covers six positions:

1. Whether the company pushes its own standard DPA or takes customer paper.
2. Audit rights: a SOC 2 report, or on-site audits.
3. The shortest breach notification window the company has agreed to.
4. Subprocessor approval: notification only, or a customer veto.
5. Data location commitments, meaning whether the company can commit to a region.
6. Deletion on termination: how many days, and whether deletion is certified.

The controller side has no separate list. The interview describes it as "Same questions, opposite polarity," so each of the six topics becomes a question about what vendors must agree to. One further question follows both lists: which single DPA term is an automatic reject.